# Design note: ingesting the Compliance API Activity Feed into a SIEM

**Scope.** This note covers a pipeline that sends `Activity` records from the Claude Compliance API into a security information and event management (SIEM) system such as Splunk, Datadog, Microsoft Sentinel or Cribl.

**Joins.** Identity correlation maps `actor.user_id` to the identity provider's stable user identifier, with `actor.email_address` matched to directory email when a stable ID is unavailable. Network, VPN and endpoint logs match on `actor.ip_address`. The `actor.user_agent` field links to endpoint and device inventory and shows which client app made the request. For any source at all, `created_at` supports time-window correlation.

**Access to compliance data.** The pipeline ingests `compliance_api_accessed` activities along with the other types, so the SIEM records who queried compliance data and when. Most calls to the Compliance API produce one. A query can be limited to them with `activity_types[]=compliance_api_accessed`. The client then picks activities whose `actor.type` is `api_actor` and reads `actor.api_key_id` to tie the access to one Compliance Access Key or Admin API key.

**Known limit.** That access record is incomplete. Some calls, successful ones included, produce no activity. Dashboards should not present a gap in these activities as "no one queried compliance data."

**Retention.** Anthropic controls retention of Activity Feed records and keeps them for 6 years. If a legal-hold or audit horizon for activity metadata extends past 6 years, the pipeline writes Activity Feed pages to an archive of its own at ingestion. Local session transcripts (sessions on users' machines) get the same treatment when they must be kept beyond 6 years.